"Is that in the system, or did someone just mention it?" Helena, a sales director at a furniture wholesaler, asks this about every status summary her reps send. A close date that was entered officially means something different to her than one a colleague floated in chat.

Claude Tag keeps that distinction visible. It is Claude added to a team's channel as @Claude, and when a customer relationship management (CRM) system is connected to the channel, it answers questions about a deal or account from both the CRM record and the team's conversation there. Its answer says which part came from the record and which part came from the conversation. Helena can ask about a deal in the account's channel and tell from the reply itself where the close date came from.